**Errors that look like they need no checking**

The worst kind of wrong answer is one that conceals the problem, because nothing about it looks as if it needs checking. Such answers arise when a gap in the data, such as an empty field, an unmatched row, a file that never arrived or an export that quit weeks earlier, is mistaken for information about the plant itself. This is the recurring failure named in "Absent is not zero, and stale is not current," the shared guidance file of Anthropic's Claude for Manufacturing plugin.